To keep an ad campaign from reaching the market without a human actively choosing it, three controls apply when Claude creates or edits campaigns: new campaigns start paused, approval levels can be set by the customer for each account, and stakeholders approve or reject every change on an approval page. These guardrails belong to the Supermetrics Claude connector, and they were part of its design from the start instead of being added after testing. Mikael Thuneberg, co-CEO of Supermetrics, said the system should never act in a way "that could surprise the user."